**One of my eval scores is like golf: small numbers win. Must I negate it before logging hill-climb results?**

Log it as is and declare the direction. In the `_state.json` of an eval hill-climbing loop for a Claude app (`/claude-api hillclimb`), add `"better": "lower"` to that entry in the `metrics` list:

```json
"metrics": [
  {"id": "pass",      "kind": "binary", "label": "Pass"},
  {"id": "quality",   "kind": "judge"},
  {"id": "verbosity", "kind": "float",  "better": "lower"}
]
```

Here `verbosity` is the smaller-is-better metric. The list itself is optional: omit `metrics` and the report infers them from the union of grade keys in `results.jsonl`. Order matters when you do write it, because the first `binary` metric (otherwise `metrics[0]`) becomes the report's headline.